**Where Claude Code and Cowork artifacts land in the type breakdown**

An analyst looking for Claude Code or Cowork artifacts in the Claude API's daily artifact report finds them in the `text/html` rows, which is the type both products' artifacts report as. Other rows carry canonical MIME types such as `image/svg+xml`, `application/vnd.ant.react` or `text/markdown`, and a row can also be labeled `other`. The field holding these labels in Get Artifact Activity (`/v1/organizations/analytics/artifacts`) responses is `artifact_type`.